**Switching Claude Code to fullscreen restarts the process**

Marta, a front-end developer, wants Claude Code to use its fullscreen display and assumes the change works like a toggle inside the running session. The command she needs is `/tui`, which switches Claude Code between its renderers, fullscreen and default:

```text
/tui fullscreen
/tui default
```

The first command moves to fullscreen rendering, and the second switches back. Either switch restarts the Claude Code process.

That restart is why the command sometimes refuses. In a session that Claude Code declines to restart, `/tui` leaves the renderer as it is and saves nothing. Claude Code declines when background work, such as a background shell or a subagent, would be abandoned, or when the session has restrictions that can't be passed to the restarted process. The message Marta sees tells her which cause applies.